Limits looked free to the developer of a solar-panel quoting agent on the Claude API: add a clock for Claude to watch, add a cutoff in code, and ship. A colleague asked whether the quotes were still right.

Both additions have a price. The clock is a signal, a count that Claude sees and paces itself to, and pressure to finish can cost quality. The cutoff is a stop, enforced from outside the model where Claude cannot see it, and each time it fires it costs an answer: that homeowner gets no quote from the task.

So the developer runs the eval, the set of test tasks used to judge the agent, with the limits in place and looks at both effects: how the quality of finished quotes moved and how many tasks were ended. This holds for limits on tokens, calls and seconds alike, each set above what healthy tasks need.